After adding retry logic to her team's meeting note-taker, site reliability engineer Hannah starts seeing results of 8 and 16, and occasionally 15, from Zoom. She suspects the service is connecting more than once.

The names support her suspicion. In RTMS_STATUS_CODE, the Zoom RTMS enum of result codes documented in the partner-built Zoom plugin for Claude, three values concern duplicate or existing connections. Code 8, STATUS_DUPLICATE_SIGNAL_REQUEST, means a duplicate signaling connection. Code 16, STATUS_DUPLICATE_MEDIA_DATA_CONNECTION, means a duplicate media data connection. Code 15, STATUS_MEDIA_DATA_ALL_CONNECTION_EXIST, means that all media data connections already exist. The code tells her which side to examine: 8 points to signaling, while 15 and 16 point to media data. Hannah groups the three numbers in one alert, though they are not adjacent in the table, and reviews where her retries open connections.